A prompt measured on Claude Fable 5 has the same token count on Claude Mythos 5.2. That equality holds across a group of six models: versions 5, 5.1, and 5.2 of Claude Fable, and versions 5, 5.1, and 5.2 of Claude Mythos. The reason is that all of them turn text into tokens with one common tokenizer, the one that first arrived with Claude Opus 4.7.